Learning that `canary` runs unsandboxed as the local user put new things at stake in its threat model. SSH keys, cloud tokens, the browser profile and the home directory became the "invoking user's account" asset. Places where an attacker could persist as that user, like crontab, `~/.bashrc` or `~/.config/systemd/user`, became "host integrity". `claude-opus-4-7` rated both high, while treating the input file as low-value data and yet the primary attack vector. This revision of the assets table followed the owner interview in the sample run of the Claude Cookbook vulnerability detection agent (Python Claude Agent SDK, April 22, 2026).